"Where do your adjudicated claims live?" is the opening question, asked so that a payer's claims end up in `data-cache/corpus.duckdb`. A user who doesn't know the answer is walked through `LOAD-CLAIMS.md`; one who already holds a `.duckdb` with the canonical tables skips the load and that file is used as is. A brief covering the corpusDb path, quarter and line of business follows, and scope is confirmed. Together these make up the first step of Anthropic's `fraud-detection` skill in anthropics/healthcare.